**My Claude Code plugin install says "not found in marketplace" and something about my local copy being out of date. Did the plugin get pulled?**

Not necessarily. A marketplace is a catalog that Claude Code installs plugins from, and the lookup runs against the copy on your machine. When `Plugin "<name>" not found in marketplace "<marketplace>"` carries the hint `Your local copy may be out of date — try claude plugin marketplace update <marketplace>` or `The marketplace couldn't be refreshed (...)`, Claude Code skipped the refresh before looking, for instance because you were offline. Your catalog may be stale. Refresh it from inside a session, then repeat the install:

```text
/plugin marketplace update <marketplace>
```

Should the second attempt fail with the same message, check that the plugin name is right.